# How to use the Anthropic-hosted client identity for a managed MCP server

In Claude Desktop on 3P, an entry in `managedMcpServers` can sign in through OAuth with a client identity that Anthropic hosts. The in-app configuration window lists this option as **Anthropic-hosted client identity (requires Claude.ai sign-in)**.

1. **Write the mode explicitly.** Set `oauth.mode` to `hosted` every time. An `oauth` object without `"mode": "hosted"` is treated as Bring your own client. That mode needs a `clientId` beside `authorizationServer`, so the app drops the entry.

2. **List the issuers.** `oauth.authorizationServer` is required in this mode. Give it a JSON array holding the issuer string or strings exactly as the server's authorization server advertises them. Anthropic signs the identity for these issuers and no others, so copy the advertised value without altering it.

3. **Leave the client ID alone.** Do not set `oauth.clientId`. Claude.ai fills it in with the URL of Anthropic's hosted client-metadata document.

4. **Decide on scopes.** `oauth.scope` holds the scopes to request, separated by spaces in one string. If it is omitted, the scopes that the server advertises are requested. The setting becomes required with Tenant ID, with Auto-connect, or when no resource parameter is sent.

A minimal `oauth` object, shown apart from the rest of the entry, has two keys:

```json
"oauth": {
  "mode": "hosted",
  "authorizationServer": ["https://auth.example.com"]
}
```

To request specific scopes instead of the advertised ones, add a third key, with the placeholders replaced by scope names that the server uses:

```json
"oauth": {
  "mode": "hosted",
  "authorizationServer": ["https://auth.example.com"],
  "scope": "<first-scope> <second-scope>"
}
```